A private equity analyst has four items on her desk: a list of steps for screening deals, notes on calling a data provider's API, a description of her fund's database tables, and a spreadsheet template. She wonders which of these can go into a reusable add-on for Claude.

All four can, according to the skill-creator skill in Anthropic's financial-services repository. A skill is a modular package that extends Claude's capabilities, and skill-creator lists four things skills provide:

1. Specialized workflows: multi-step procedures for specific domains, like her screening steps.
2. Tool integrations: instructions for working with specific file formats or APIs, like her API notes.
3. Domain expertise: company-specific knowledge, schemas and business logic, like her table descriptions.
4. Bundled resources: scripts, references and assets for complex and repetitive tasks, like her template.